**We're moving a shell-running agent from Claude Sonnet 4.6 to Claude Opus 4.7. Does the fixed cost of declaring the bash tool stay the same?**

It goes up. The bash tool is the client tool that lets Claude request shell commands for your application to run, and its definition adds input tokens to each request that includes it:

| Model | Input tokens added |
| --- | --- |
| Claude 4.7 and later models, Claude Mythos Preview | 325 |
| Claude 4.6 and earlier models | 244 |

Your migration therefore moves the definition from 244 to 325 tokens, a difference of 81. Neither figure covers the tool use system prompt, a separate per-model addition that applies whenever any tool is present in the request. Count both when you estimate input tokens.